A cost spreadsheet that applies 10% of the base input price to all cached input will overestimate for eight Claude models. Ten percent is only the general rate. Claude Sonnet 5.5, Claude Sonnet 5.6, Claude Opus 5.5, and Claude Opus 5.6 charge half of that, 5%. Claude Fable 5.1, Claude Fable 5.2, Claude Mythos 5.1, and Claude Mythos 5.2 charge 2.5%. The line item in question is the prompt caching read price, and it has to be looked up per model.